**Spotting a tool call that awaits approval in Managed Agents**

Some tool calls in the Claude Managed Agents beta (`managed-agents-2026-04-01`) do not proceed on their own: they stay paused until the client allows or denies them. To find such calls, an application reading a session's events over raw HTTP looks at those of type `agent.tool_use`, `agent.mcp_tool_use` and `agent.custom_tool_use`. The field to check on each is `evaluated_permission`, and the value that identifies a waiting call is `"ask"`.